**Q: My script reads several settings from `.claude/my-plugin.local.md` and runs sed on the file once per field. I figured that's the recommended approach. Isn't it?**

The plugin-settings parsing guide in the plugin-dev toolkit for Claude Code (anthropics/claude-plugins-official) advises against it: "Re-parse file for each field" is listed as a "Don't". When settings are read multiple times, the guide recommends parsing the frontmatter (the YAML between the `---` markers) once into a variable and extracting each field from that cached copy:

```bash
# Parse once
FRONTMATTER=$(sed -n '/^---$/,/^---$/{ /^---$/d; p; }' "$FILE")

# Extract multiple fields from cached frontmatter
FIELD1=$(echo "$FRONTMATTER" | grep '^field1:' | sed 's/field1: *//')
FIELD2=$(echo "$FRONTMATTER" | grep '^field2:' | sed 's/field2: *//')
FIELD3=$(echo "$FRONTMATTER" | grep '^field3:' | sed 's/field3: *//')
```

The guide presents this caching as a performance optimization.